`tool_result` is the required channel for text that a user would not expect Claude to trust, with stored memory and files other people can edit as the standard examples. The distinction arises in Claude API applications that move file contents out of the system prompt to keep preserved thinking valid, meaning earlier `thinking` blocks still match their recorded conversation on models such as Claude Fable 5.2. Such text goes neither in a user message nor in an appended system message. A file that the user does expect Claude to follow may be placed in a user message.